# Pull Request: Stop Mutating History in the Tool Runner

**Problem.** Our Python SQL agent uses a Claude API model with preserved thinking, where a replayed `thinking` block verifies only if the conversation before it is unchanged. The tool runner edited that conversation in three places.

**Change 1: normalize a copy.** The runner stripped whitespace from tool arguments in place, and the cleaned version went back to the API. That break is `tool_use_rewritten` (`blocks_modified`). Now `tool_use.input` is echoed exactly as received.

```python
import copy

def run_tool(block, execute, limit):
    args = copy.deepcopy(block["input"])   # history keeps the original
    args["query"] = args["query"].strip()
    return execute(args)[:limit]           # bounded before the first send
```

**Change 2: bound output up front.** A cleanup pass used to shorten `tool_result` content from earlier turns. Trimming or clearing a result that was already sent is diagnosed as `tool_results_rewritten` (`blocks_modified`). The `limit` above now applies before Claude ever sees the rows, and the cleanup pass is deleted. If we bring back a client-side prune, it may run only at a declared boundary and must be a pure function of the growing history.

**Change 3: clear old results on the server.** Long sessions still need stale results removed, so we use server-side context editing: `clear_tool_uses_20250919`, under the beta `context-management-2025-06-27`. Our charting tool returns its images inside its own `tool_result`, so context editing can clear those too.

**Change 4: replay wire JSON.** History no longer passes through our `Message.from_dict` and `to_dict` methods. That round trip reformatted numbers and coerced keys, which the API labels `reserialized` (`blocks_modified`). The comparison script `prefix_diff.py` showed it as a long run of `changed at char N` lines spread over many messages.